Sam, a mobile developer, starts a task from claude.ai and picks his company's own servers to run it. A machine picks the task up, but Claude never answers his first message. The company routes outbound traffic through a proxy.

That proxy is a suspect. Sam is using a Claude Code self-hosted environment, a public beta on Team and Enterprise plans that is off by default, in which a runner on company hosts claims each cloud session and starts a Claude Code process for it. Session streaming uses server-sent events over HTTPS, so any proxy in the path must not buffer responses.

When a runner picks up a session but Claude never answers its first message, the proxy's handling of long-lived responses may be the cause. Sam should ask the network team to check whether the proxy buffers responses or interferes with long-lived ones from `api.anthropic.com`.